**Summary-indexed retrieval in the Claude Cookbook RAG guide**

Retrieval Augmented Generation (RAG) answers a question by finding relevant passages in a knowledge base and handing them to Claude as context. Anthropic's Claude Cookbook RAG guide, published July 2, 2024 and written in Python, builds such a system in levels. Its second level is summary indexing, in which every chunk (a piece of a document with a heading and body text) also carries a short summary written by Claude.

The summary is used twice. The first use comes at indexing time, when the `load_data(data_file)` method of the `SummaryIndexedVectorDB` class turns each chunk into one string and embeds it. The heading comes first, the original text second and the summary last, separated by blank lines:

```python
texts = [
    f"{item['chunk_heading']}\n\n{item['text']}\n\n{item['summary']}" for item in data
]
```

One embedding therefore represents all three parts of a chunk. The class also keeps each complete item as metadata with `self.metadata = data`, which means that a search result arrives with the heading, the text and the summary still attached.

The second use comes at question time. The vector database is searched for the top k documents most similar to the query. For each of them, the chunk heading, the summary and the full text go into the context given to the language model, and the answer is generated from this enriched context.

The reason for including summaries in both phases is that the model receives two views of each relevant chunk: a concise overview from the summary and the details from the full text. The guide presents the benefit as a possibility, namely that answers could become more accurate and relevant, and it runs evaluations to check.